The project selector in the Google Cloud Console is where you find your Google Cloud project ID, a value you need when connecting to Claude on Vertex AI from Python. With the Anthropic Python SDK, that ID is passed when you create the Vertex AI client, `AnthropicVertex`, through the argument named `project_id`:

```python
from anthropic import AnthropicVertex

client = AnthropicVertex(region="global", project_id="your-project-id")
```

What appears between the quotes above is only a stand-in, so copy the ID of your own project from the console and put it there.